**A dropped connection in the middle of a plugin operation**

If the connection drops before a response arrives from the Plugins API for Claude Enterprise, the next step depends on what was sent. Promoting or rolling back a version, setting access or a marketplace default, running a validation, or reading data can simply be sent again. A new plugin or version may already be on the server, so do not resend that upload blindly. The same split applies after a `500` or a `503`, the usually temporary status that merits bounded retries with backoff.